A release reviewer is looking at a proposed change to Anthropic's Java client library. It compiles and the ordinary tests pass, but she wonders whether anything checks that other people's programs still work with it, such as those on an old Java version or written in Kotlin.

The anthropics/anthropic-sdk-java repository has a module for this, `anthropic-java-ecosystem-test`. It verifies that the Anthropic SDK for Java still works for downstream consumers, meaning programs that depend on the SDK. The module does three things. It runs ProGuard/R8 shrinking checks. It executes a Java consumer on a real Java 8 runtime, the oldest version in the SDK's stated requirement of Java 8+. It also compiles and runs a Kotlin consumer with the Kotlin 1.8.20 compiler. Its results are where the reviewer finds her answer.